**A panel that updates only when the window is resized**

Lena, a site reliability engineer, shows a status word in a side pane from her Claude Code mod, a plugin that draws interface. Her code changes the variable behind it, yet the pane keeps the old word. Oddly, dragging the terminal wider makes the new word appear.

What a mod draws is a snapshot of whatever its `ui.render` hook returned on its most recent run. Nothing new shows until the hook runs again. Claude Code reruns it unasked when the props of the render site (the place being drawn, such as a pane) change, or when the terminal's width changes, which explains the resize effect. It does not run the hook on a timer, and it has no way to notice that a variable in the module changed.

Lena has to request the redraw herself:

```javascript
status = 'healthy'
$.ui.invalidate('ui.render')
```